Quick entry is a feature of Claude Desktop on Mac. Claude Desktop is Anthropic's desktop app for Claude and can be deployed on both Windows and macOS, but quick entry is documented specifically for the Mac app. The Claude Help Center explains how to use it in "Use quick entry with Claude Desktop on Mac," one of the General articles in the Claude Desktop collection.